**Q: I closed Claude Code last night and resumed the session this morning. I assume my checkpoints were wiped when I quit, so there's no rewinding now, right?**

They weren't wiped. Checkpoints, the restore points Claude Code creates for files Claude edits, are stored together with the conversation. When you resume a session, its checkpoints come back with it, and `/rewind` works as it did before you left. Run it in the resumed session and the rewind menu will list the prompts you sent, including the ones from last night. File snapshots don't last forever, though: by default Claude Code's retention sweep deletes them about 30 days after the session last saved one.